The SDK's automatic retries cannot rescue a Claude API request once the organization has hit its tier's monthly spend cap, and manual retries do no better: every attempt fails until access resumes. During the pause the API answers with HTTP 429 and leaves out the `retry-after` header. The error type in that response is the one also used for rate limits, as this fragment of the `error` object shows:

```json
{ "type": "rate_limit_error" }
```